# Anatomy of the `LiveTranscription` React component

The Zoom plugin is a partner-built Claude plugin in the anthropics/knowledge-work-plugins repository. Its video-sdk skill contains a live transcription example for the Zoom Video SDK for Web, and part of that example is a React component in TypeScript called `LiveTranscription`. Two names come from the `@zoom/videosdk` package, `VideoClient` and `LiveTranscriptionLanguage`, and the component accepts two props: `client` and `isHost`.

```typescript
import { VideoClient, LiveTranscriptionLanguage } from '@zoom/videosdk';

interface TranscriptionEntry {
  displayName: string;
  text: string;
  timestamp: number;
  isFinal: boolean;
  source: string;
}

interface TranscriptionProps {
  client: typeof VideoClient;
  isHost: boolean;
}
```

Every caption on screen is a `TranscriptionEntry`. Its five fields record the speaker's display name, the transcribed words, a numeric timestamp, whether the caption is final, and its source, which in the SDK's `caption-message` payload is `'caption'` or `'translation'`.

Captions come in two kinds. An interim caption is still being updated, and a final caption is finished. The component stores them separately:

```typescript
const [transcriptions, setTranscriptions] = useState<TranscriptionEntry[]>([]);
const [interimMap] = useState(new Map<string, TranscriptionEntry>());
```

Finished captions accumulate in the `transcriptions` array. Unfinished ones live in the Map under a key built as `` `${userId}-${source}` ``, which means that each combination of speaker and source holds a single interim entry at a time.

The `isFinal` field also drives appearance. Each row prints the display name in bold and then the text, and it receives the CSS class `final` or `interim` according to `isFinal`. A `<style jsx>` block colors interim rows gray (`#888`) and sets them in italics, so a viewer can tell them apart from final rows.